A C# client that uses an API key can name its workspace to the Claude API by listing the id among its extra headers. In the Anthropic C# SDK, that is an `anthropic-workspace-id` entry in the `ExtraHeaders` dictionary of `ClientOptions`. There is one shortcut that does not work under API key authentication, because it leads to no header being sent: setting `ANTHROPIC_WORKSPACE_ID`.

```csharp
var headers = new Dictionary<string, string> { ["anthropic-workspace-id"] = "wrkspc_..." };
AnthropicClient client = new(new ClientOptions { ExtraHeaders = headers });
```